**Credentials kept in a non-default folder**

A cloud administrator has moved her AWS and Kubernetes credentials to another folder inside her Windows profile. She knows the sandbox shields their default locations and asks whether the new ones are covered.

The exclusion list of the Anthropic Sandbox Runtime's profile read grant (Windows alpha) protects each tool's store where the tool keeps it by default. When the environment moves a store elsewhere inside the profile, the grant also protects what these variables name:

- `CARGO_HOME` (its `credentials` and `credentials.toml`)
- `GRADLE_USER_HOME` (its `enterprise\keys.properties` and `develocity\keys.properties`)
- `GNUPGHOME`, `DOCKER_CONFIG`, `AZURE_CONFIG_DIR`, `GH_CONFIG_DIR`
- `AWS_SHARED_CREDENTIALS_FILE`, `AWS_CONFIG_FILE`, `NETRC`
- each file in `KUBECONFIG`

Her files are covered if these variables were set when the grant ran. Other variables that move a credential store are not followed, so she adds any such place with `--exclude`.